`modelcontextprotocol/ext-apps` is the GitHub repository for MCP Apps, the Model Context Protocol (MCP) extension for interactive UI applications. It lives at https://github.com/modelcontextprotocol/ext-apps and holds three things a developer commonly needs: the source code, the examples and the issue tracker. One of those examples is basic-host, a test host for development found under `examples/basic-host`. To get a local copy, clone it:

```bash
git clone https://github.com/modelcontextprotocol/ext-apps.git
```